Choosing how an agent thinks is the platform's job in Claude Managed Agents. A developer who moves from direct Messages API calls may look for the place to pick a thinking mode on the agent and won't find one, because Managed Agents decides that configuration. The missing piece is the `thinking` field, which exists on `messages/create` requests but is not part of an agent.